**22 Firefox vulnerabilities in two weeks**

Twenty-two Firefox vulnerabilities, 14 of them rated high-severity, were discovered within a two-week period, Anthropic reported on March 6, 2026. Proofs-of-concept and candidate patches for Mozilla accompanied them. The model responsible for the discoveries was Claude Opus 4.6, and Anthropic published the result under the title "Partnering with Mozilla to improve Firefox's security."